**Q: So in Claude for Manufacturing's intake skill there's no "bid with conditions" category, and a job with some capability problems can still come back as a plain bid?**

Correct. The `customer-inquiry-intake` skill in Claude for Manufacturing has two recommendations, `bid` and `no_bid`. Constraint violations are the specific places where a request conflicts with what the plant can build, such as a tolerance tighter than the plant's demonstrated capability. They stay on their own list, separate from the recommendation, and a `bid` can still carry them. The skill's bid/no-bid reference describes that result this way: "That is a bid with reasoning, not a third recommendation." An estimator therefore sees `bid`, the reasoning behind it, and the list of violated constraints alongside.